**Forum thread: "Can our memory stores and vaults live in Git too?"**

> We already keep our Claude Platform agent definitions in a repository. Is that limited to agents? We would also like a pipeline to roll changes out.

**Accepted answer**

It is not limited to agents. The command you want is `ant apply`, part of the Anthropic CLI (`ant`). It handles six kinds of resource as version-controlled files:

- agents
- environments
- skills
- memory stores
- vaults
- deployments

Memory stores and vaults are both on the list. Do not copy your agent file and rename it, though, because the file layout is specific to each kind.

Three mechanics are worth learning before you add files. First, `ant apply` infers which kind a file describes. Second, one file can point to another by its path. Third, the workflow involves a file named `claude-lock.json`.

A pipeline is a supported idea, as `ant apply` has a CI setup. The command accepts six flags: `--dry-run`, `--yes`, `--force`, `--prune`, `--upgrade` and `--lock-file`. Look up what each one does before it goes into an unattended job.

**Reply from the original poster**

> How should the pipeline log in?

**Follow-up**

Claude Platform offers three credential options: API keys, interactive OAuth login, and Workload Identity Federation (WIF). Each fits different situations, so compare them against your pipeline. If you go on to configure profiles, the WIF reference is where the profile file's schema and the configuration directory's layout are defined. It also gives the order of precedence among credentials.